**Prompt text in a telemetry backend that nests dotted keys**

An observability engineer named Hana collects OpenTelemetry events from Claude Code. Her backend treats a dot in a key as a level of nesting, and she wants a dependable field for reading the prompt on each `user_prompt` event.

Claude Code 2.1.287 (October 1, 2026) added `prompt_text` to the OpenTelemetry `user_prompt` event for exactly this kind of backend. The field is a copy of `prompt`, so Hana can point her queries at `prompt_text`.

The addition carries a warning. Because the new field repeats the same content, any place that drops or masks `prompt` should drop or mask `prompt_text` too. One of Hana's pipelines already strips `prompt` before storing events, so she adds `prompt_text` to that same rule; a rule naming only `prompt` would leave the copy untouched.